Diego is building a change-history dashboard for his team's developer tooling. His first version treated every edit record for the code server connection as a full snapshot, and many columns came out blank. He also hoped to see old and new secret values side by side.

The blanks are expected. In the Compliance API activity feed (`GET /v1/compliance/activities`), an admin's edit to a GitHub Enterprise (GHE) configuration appears as `ghe_configuration_updated`, a `GheConfigurationUpdated` object. It records a previous/new field pair only for a setting that changed in that update. If only the port changed, `port` and `previous_port` are recorded and the other pairs are not.

Secret credentials are never recorded in this activity. It says only whether they were replaced, through flags such as `webhook_secret_updated`. Diego should display each entry as a list of changes and show secrets as replaced or not.